**When tools from newly added MCP servers become usable**

After a TypeScript Agent SDK app changes its MCP servers with `setMcpServers()` and awaits the promise, the next turn can already use tools from the servers that connected. This holds because the promise waits for each new stdio, HTTP or SSE server to either connect or fail. The resolved value reports the outcome in three fields: the string arrays `added` and `removed`, and `errors`, a `Record<string, string>`. Its type is `McpSetServersResult`.

```typescript
function report(result: McpSetServersResult) {
  console.log(result.added, result.removed, result.errors);
}
```